A developer-tools researcher is writing a talk on whether coding assistants could spot and look up security problems while software is being written. She wants a vendor's stated plans.

In Vanta's Claude case study, VP of Engineering Iccha Sethi said Vanta was exploring how to expand its Model Context Protocol (MCP) server integration to consumer-facing APIs and existing developer tools. "We envision workflows where agentic coding tools could automatically fetch remediation instructions or highlight compliance issues needing attention," Sethi said. Remediation instructions are Vanta's Claude-generated directions for fixing failed compliance tests. Sethi said of generative AI in compliance and security: "This represents a shift-left approach, where compliance merges with security to become real-time and proactive." The researcher should present these workflows as Vanta's vision and exploration at the time of the case study.